Two surprises await a response parser moved from Claude Haiku 4.5 to Claude Haiku 5.5. First, the opening content block may be a `thinking` block and not the answer, since adaptive thinking is on by default. Second, the thinking text itself is left out unless requested. The first is solved by choosing blocks through their `type` field instead of their position. The second is solved by setting `thinking.display` to `"summarized"`, which delivers summarized thinking.